The budget for testing a bicycle-repair diagnosis chatbot keeps running out early. Its developer adds up tokens from the graded answers only, since those are what ended up in the report, and the Claude API bill is higher than that sum.

An eval runner's spend accounting has to cover every attempt, including retried ones and failed ones. A call can complete and be billed, then fail afterwards, for example when the grader crashes. That attempt never produces a graded row, but it cost money.

To make the total possible, each error row in the `errors.jsonl` sidecar keeps the attempt's `model` and `usage` whenever the call completed. The developer's cost calculation then adds the usage on those error rows to the usage in `results.jsonl`. If the runner re-runs failed cases, each attempt counts toward cost regardless of which attempt's grade is reported.